**Where Claude's crisis support resources come from**

When a conversation with Claude touches on emotional distress, suicidal thoughts, or self-harm, Claude may show crisis support resources in a banner or in its responses. These resources are of two kinds: crisis helplines, where a trained person offers support by phone, text, or chat, and a digital safety plan, a short personal plan for getting through moments when thoughts of suicide or self-harm come up. Each kind has its own outside provider.

The helplines come through Anthropic's work with ThroughLine, an organization that curates and maintains a global directory of verified crisis helplines. The selection a person sees depends on their location, so that the options offered are local and relevant. Helplines operate in countries around the globe, many of them in local languages, and anyone can look up services for their own region at claude.findahelpline.com.

The safety plan tool is provided by Koko, a nonprofit that builds free, anonymous mental health tools. Koko is not part of Anthropic, and helpline responders are not Anthropic employees.

That separation also applies to data. A person's interactions with Claude remain with Anthropic, which does not pass conversations to helplines or to the safety plan. Helpline personnel cannot see the messages, the account information, or anything else about how someone uses Claude, and the safety plan has no access to them either.

For medical emergencies, active injuries, or immediate physical danger, the right contact is emergency services (911 in the US and Canada, 112 in much of Europe) or the nearest emergency room.